**I left Claude Code idle on my Mac over lunch, and my background tasks had been stopped when I got back. What did that?**

Memory pressure is a possible cause. On macOS and Linux, Claude Code stops running background tasks when the operating system reports critical memory pressure, but only under two conditions: the session has been idle for 30 minutes or more, and no turn or subagent is running. A lunch break can meet both.

Check the debug log to confirm. It says why tasks were stopped, and also why a pressure event left them running. To opt out of these memory-pressure stops, set the `CLAUDE_CODE_DISABLE_BG_SHELL_PRESSURE_REAP` environment variable to `1`.